A QA engineer, Hana, is building a fake server so her team's tests can remove files without touching the real Claude API. She needs a canned success reply that matches what production sends back.

The call being imitated is Delete File, the beta-reference Files API endpoint at `DELETE /v1/files/{file_id}`. When it succeeds, the status is HTTP 200 and the body is a short JSON object like this:

```json
{
  "id": "file_011CNha8iCJcU1wXNR6q4V8w",
  "type": "file_deleted"
}
```

The `id` value is the ID of the file that was just deleted, and `type` is `"file_deleted"`, the only value it takes for a file deletion. Hana configures her mock to answer with status 200, to copy the requested file ID into `id`, and to set `type` to that fixed string. Her tests then check both values.